Letting people into the web console of a self-hosted Claude Managed Agents server takes three pieces: single sign-on with the terminal login included, HTTPS in front of the console, and the console's address registered on the identity provider application. An administrator puts these in place a single time. If the goal is just to try the console on one machine, the alternative is the release's mock sign-in provider.